Did the upgrade fail to finish, or did it finish and then cause trouble that you can't resolve? In self-hosted Claude Managed Agents, a failed upgrade calls for troubleshooting first, as you might still get it through. An unfixable problem caused by the upgrade is the case for a rollback to the old release. One more check comes before you start: workload authorization grants have separate rollback rules, which exist because grant credentials can be lost and removed access can return.